Being saved or not separates two kinds of agent in a Claude Managed Agents multiagent setup. An agent that is defined as session threads are spawned, or within the plan of a workflow run, and that is not saved is an inline agent. A saved agent resolved to a specific version is a predefined agent. In the Anthropic Terraform provider, the `anthropic_beta_agent` data source reports them under `multiagent.multiagent_20261001` as `inline_agents` and `predefined_agents`.